**Moving a conversation versus passing a note in Claude Code**

To carry an entire Claude Code conversation, or its context, somewhere else, resume that session. To pass along only a finding, status or decision, have Claude write a note to the other session. That note is a cross-session message, and only its text travels: the sending session's history and files are never included. Cross-session messages work from Claude Code v2.1.224 on macOS and Linux and from v2.1.234 on native Windows.